**The `/compact` command in Claude Code**

`/compact` summarizes the Claude Code conversation so far into a short recap. This frees space in the context window (the most text the model can consider at once) while preserving the essential context.

```
/compact
```

It is meant for moments when you are mid-task and need to keep going. Claude Code also compacts automatically as you approach the context limit, so hitting a hard wall is rare.